**Q: Once I tell claude-for-legal's /demand-intake that I want an aggressive letter, it just records that and never revisits it, right?**

Not necessarily. Tone is first captured in the per-matter posture step, but the strategic block of /demand-intake returns to it in question 11, tone posture. There the skill tells Claude to probe the trade-off if you chose a stronger tone than the facts seem to warrant, or a weaker one.

The skill also considers it worth saying explicitly that an aggressive tone burns the relationship. In its view, `measured` is usually the right call when the sender wants to keep the business relationship but needs to protect its legal position.